Claude Team and Claude Enterprise are the plans Anthropic names for anyone who cannot use the Claude Team plan for scientists, whether because they work at a for-profit organization or because they do not meet that plan's eligibility criteria. Anthropic says that both offer the same capabilities at standard pricing. Plans can be compared at claude.com/pricing, and Anthropic's sales team can be contacted for help choosing the right fit.